After a conference, a consultant has three different labels in his notes for rebuilding software delivery around AI, and he needs to tell a client whether they mean different things. Anthropic's AI-native SDLC playbook says they describe the same shift: the AI-native SDLC is also called the agentic SDLC, the AI SDLC or agentic software development. SDLC means software development lifecycle, the path from idea to production. The playbook describes the AI-native version as a reimagined process that combines the old control objectives with new enforcement. The linear flow becomes a loop, AI is embedded at each point, and handover between stages is automated to address manual, clunky handoffs. He can also tell the client that, according to the playbook, most organizations sit somewhere between the traditional and AI-native ends of the spectrum.